A freelance engineer has finished a change to the Vertex client of the Anthropic SDK for TypeScript, and it alters a type that users of the package see. Before opening the pull request he asks where to record what he did. In the anthropic-sdk-typescript repository each package has its own `CHANGELOG.md`, and the repository's CLAUDE.md says a pull request adds its line to the changelog of the package it changes. His edit is in `packages/vertex-sdk`, so the line goes in that package's `CHANGELOG.md`.

Because he changed a public type, a second rule from CLAUDE.md applies. A public type change is described in two places: the type's doc comment and the changelog line. He writes the description in both before asking for review.